**Moving to infrastructure as code. Plan is to archive everything the Connect workload wizard made and rebuild it from code. Sound right?**

Skip the teardown. Workload Identity Federation (WIF) issuers, service accounts and rules that came from the Claude Console's **Connect workload** wizard show up in the Admin API list endpoints. Read them out, then import them into your infrastructure-as-code state rather than creating them a second time. With the Python SDK and an `org:admin` OAuth token:

```python
client = anthropic.Anthropic()

for account in client.organization.service_accounts.list():
    print(f"{account.id}: {account.name}")
for issuer in client.organization.federation.issuers.list():
    print(f"{issuer.id}: {issuer.name}")
for rule in client.organization.federation.rules.list():
    print(f"{rule.id}: {rule.name}")
```

The output identifies what to import: `svac_...` for service accounts, `fdis_...` for issuers and `fdrl_...` for rules.